**The medication dosing block with web search**

Anthropic's medication dosing block (system prompt text in `<medical_guidance>` tags) has Claude check the product's label before answering a question about a child's over-the-counter dose when web search, such as the web search tool, is available. Under the versions for Claude Fable 5.2, Claude Opus 5.6 and Claude Sonnet 5.6, the model searches for the label and confirms it against an official copy of that same label, such as DailyMed. The check adds latency and search costs.